`$B` is the shell variable that holds the report builder's path when the claude-api skill generates an eval report. It first points to the full builder, `build-report.mjs`, and switches to `build-report-lite.mjs` if that file does not exist. Node then runs the chosen script on the eval's flow directory.

```bash
R="<base directory>/shared/evals/report"
B="$R/build-report.mjs"; [ -f "$B" ] || B="$R/build-report-lite.mjs"
node "$B" .claude/hillclimb/<flow>/
```

Here `<base directory>` is the skill's base directory, displayed when the skill loads, and `<flow>` names the evaluated flow.